# Worked Example: One Entry in a Clinic Communication Log

In the `legal-clinic` plugin (Claude for Law School Clinics, in Anthropic's `anthropics/claude-for-legal` repository), the command `/legal-clinic:client-comms-log` creates and appends to each case's `log.md`, the running record of client contacts. The entry below follows the plugin's template. Its names, dates and events are made up for illustration.

```markdown
## [2025-03-04 14:30] — [out] — [phone]

**Who (student):** Dana
**Who (client side):** R. Ortiz
**Duration / length:** 10 min call

**Summary:**
Called to confirm the next meeting. Client agreed to bring the lease. Client sounded tired but engaged.

**Action items:**
- Student to send a document list by 2025-03-06
- Client to bring the lease to the meeting on 2025-03-11

**Follow-up due:** 2025-03-06

**Notes:**
Client was anxious about timing.
```

The heading fills in the form `## [YYYY-MM-DD HH:MM] — [in / out] — [medium]`. Three fields come next: the student, the person on the client side, and the duration or length. The client-side field names a third party instead when, for example, opposing counsel calls.

The summary runs two to four sentences and covers substance, plus tone where it matters. Action items go both ways: what the student owes the client, with a deadline, and what the client owes the student, with expected timing. A follow-up date appears if one applies. Notes take whatever matters but fits nowhere else, such as language used, a family dynamic observed or the client's anxiety level.

Suppose Dana later finds that the meeting date was recorded wrongly. The log is append-only, so the entry stays untouched, and a new entry that references it supplies the correction. The plugin's documentation explains that the record of what was said and when belongs to the client file, and rewriting it would defeat the purpose.